A catering company's kitchen-planning app has a permissions service built in-house, and its self-hosted Claude Managed Agents server consults that service about what people may do. The next release lets chefs give menus and venue layouts to an agent. The developer who maintains the policy rules asks whether anything must be added before launch.

Yes. The release relies on the Files API, which is in preview on self-hosted servers and lets clients upload an image or document once and use it by ID. Its authorization actions carry the `file:` prefix. Two examples are:

* `file:get`
* `file:attach`

A deployment that uses its own authorization service needs rules for these actions. Because those two are examples, the rules should cover the `file:` actions as a group and not stop at this pair. Client requests that upload, list, read, download or use a file must also send the `self-hosted-files-2026-12-09` beta.